A field that a request for quote never states needs a question to the customer, while a field stated two different ways needs a decision, so the claude-for-manufacturing plugin's intake form keeps them apart. Both kinds of entry must give `line_no` (integer or null), `field` and `why_it_matters`. An absent value also requires `should_have_come_from`, and it goes in `missing_register`. A conflicting value instead requires `values_found`, each value paired with its `source_ref`, and it goes in `ambiguous_register`.